Omar runs estimating at a job shop that just took on a new customer. For the part they want, the plant's exports hold no process routing and no history of finished jobs. He needs machine hours per operation and wants to know where the numbers will come from.

The quote-build skill in the Claude for Manufacturing plugin takes hours from a labelled ladder: current routing, then closed-job actuals, then the confirmed design (rung 3), then first principles (rung 4). When routings and actuals are both missing, the first two rungs are empty, so the ladder starts at rung 3. If there is also no confirmed geometry estimate for the part, it starts at rung 4. Either way, the skill names both tabs as missing, so Omar can see why the estimate began lower on the ladder.